Leaving a testing account behind in Keycloak would give full scope coverage to any person who can start sessions of the agent linked to it. In a realm for a self-hosted Claude Managed Agents deployment, an ordinary agent's user gets only the roles of that agent's scopes, but one user is added by the same procedure with the roles of all scopes. That is the test agent's user, and the administrator deletes it each time testing ends.